# Briefing for Contributors to the Code Modernization Pane

**Subject.** The live progress pane in the Code Modernization plugin (repository anthropics/claude-plugins-official). It is built on Claude Code's early-access function hooks, a feature that may change between releases, and has been run on Claude Code 2.1.280.

**Where the code lives.** `hooks/register.ts` is the module. It binds the engine at `session.start` and wires the hooks, and everything it calls is a plain function under `hooks/`.

**How to check a change.**

```sh
claude plugin test .
tsc -p .
```

The first command runs the tests in `tests/`, which cover parsers, layout, estates in eight stacks, and the hooks through the engine's own `$`. The second typechecks them against the declaration file that `/plugin-types` writes into `.claude/types/`.

**How the pane gets its facts.** It makes no model calls. The brief's phases and approval are matched by pattern in the file, and verdicts come from `VERIFICATION.json` as its script wrote them. Whatever those methods cannot read is displayed as unknown; the pane does not guess.

**A known blind spot.** In an uplift, one of the plugin's ways of modernizing a system, changed modules are detected by comparing file names and sizes between the working copy and the legacy tree. Only the file API is used, and no program runs inside either tree. An edit that leaves a file's size exactly unchanged escapes this comparison, though a test run in the module or a write during the session reveals it.

**Not built.** The pane's README lists the cut-over console (a live legacy-versus-modern traffic diff with automatic fallback) and approvals from a phone as not built, because both need an environment this repository cannot test.